`data` and `response` are the two properties that `.withResponse()` yields in the Anthropic TypeScript SDK. `response` is the raw `Response` from `fetch()`, and `data` is normally the parsed result, because the method reads and parses the body before returning. Two cases differ: with `stream: true`, `data` is the unread stream, and for a file download it is the unread `Response`.

```typescript
const client = new Anthropic();

const { data: message, response: raw } = await client.messages
  .create({
    max_tokens: 1024,
    messages: [{ role: "user", content: "Hello, Claude" }],
    model: "claude-opus-5-6"
  })
  .withResponse();
console.log(raw.headers.get("X-My-Header"));
console.log(message.content);
```